# Five misconceptions about Claude Managed Agents, corrected

**"Creating a fresh agent per run is the simplest way to pick up prompt changes."** An agent is a persisted, versioned config, and `agents.create()` is a one-time setup step. Store the returned `agent_id` and reuse it. Changes go through `POST /v1/agents/{id}`. An update that changes the agent produces a new version, and a session can pin to a particular version when a run must be reproducible.

**"My Python client has a 30-second timeout, so polling ends within 30 seconds."** Both `httpx.Timeout(n)` and the `requests` form `timeout=(c, r)` limit the wait per chunk, and the clock resets with every byte. A connection that trickles data can block indefinitely. Raw-HTTP polling gets a hard deadline only from a `time.monotonic()` check in the loop that exits explicitly.

**"The agent can read an API key stored as an environment variable."** For an `environment_variable` credential held in a vault, the sandbox contains a placeholder, and the real value is substituted at egress. This serves CLIs, SDKs and direct API calls to non-MCP services. The exception is a service that sends the secret back in a response, which exposes it to the sandbox.

**"Archiving is a soft delete that I can reverse."** No resource can be unarchived. An archived agent, environment, session, vault or credential is read-only for good, and new sessions cannot reference an archived agent or environment. Existing sessions continue. Calling `.archive()` as cleanup on a session, or on a production agent, environment, vault or memory store, is a mistake.

**"Sessions already running can still save to a memory store after I archive it."** They keep running, but their writes do not reach the archived store. New sessions cannot reference it, and the archive cannot be undone.